**In a Managed Agents session stream, how do I distinguish an MCP tool call from a built-in or custom one?**

Look at which event arrives, because the beta Claude Managed Agents stream has separate events for each kind of tool.

Built-in agent tools emit `BetaManagedAgentsAgentToolUseEvent` when invoked and `BetaManagedAgentsAgentToolResultEvent` for the result. Tools provided by an MCP (Model Context Protocol) server have their own pair, `BetaManagedAgentsAgentMCPToolUseEvent` and `BetaManagedAgentsAgentMCPToolResultEvent`.

A call to a custom tool appears as `BetaManagedAgentsAgentCustomToolUseEvent`. For those calls the client runs the tool, once it is permitted to, and supplies the result by sending `user.custom_tool_result`.